Claude Haiku 5.5 starts at $0.10 per million input tokens and $0.50 per million output tokens on Claude Platform; both are "from" prices. It is the fastest Claude model and is intended for high-volume, latency-sensitive tasks. Claude Sonnet 5.6 serves everyday tasks with the best combination of speed and intelligence, and it costs $2 per million input tokens and $10 per million output tokens.